**FAQ for `jq` users moving to the `ant` CLI**

`ant` is Anthropic's command-line tool for the Claude API. These questions come up often for people used to `curl` and `jq`.

*What replaces `jq`?* The `--transform` flag. Its argument is a GJSON path, which `ant` applies to the response before printing it.

*My path starts at the list's outer envelope. Why does it not match the way I expect?* For a list endpoint, `ant` evaluates the path once for every item, so the path should begin at the item's own fields. The one exception is `--format raw`, where the path sees the whole page.

*How do I get a few fields for every agent, one line each?* Use a GJSON object projection together with JSON Lines output. Agents are a beta resource, hence the `beta:` prefix:

```sh
ant beta:agents list --transform '{id,name,model}' --format jsonl
```

Keep the `--format` flag. At a terminal without it, a list opens the interactive `explore` view, which ignores `--transform`.

*Is there an equivalent of unquoted string output?* Yes: `-r`, long form `--raw-output`, follows `jq` semantics and drops the quotes from a string result. Combined with `--transform`, it fills a shell variable with a bare value:

```sh
AGENT_ID=$(ant beta:agents create --name "My Agent" --model '{id: claude-sonnet-5-6}' \
  --transform id -r)
```

*Why are the keys in that `--model` value unquoted?* A scalar field such as `name` maps straight onto a flag. A structured field such as `model` takes either relaxed YAML, where keys need no quotes, or strict JSON. Both `'{id: claude-sonnet-5-6}'` and `'{"id": "claude-sonnet-5-6"}'` are accepted.